The wording "least likely to change the answers" applies to a low-risk Claude API latency change that has not yet been run against the project's eval, the test that measures answer quality. It states that the risk is lower than for other options without claiming that the risk is gone. The description is complete only when it comes with what would check it, such as running the eval on the current setup and the changed setup. "Free" and "safe" are not accurate substitutes, because both claim a result that nobody has measured yet.